Human review of tests that an agent has patched, and a check on whether a release is ready, are two needs in a QA workflow run by coding agents. One Claude marketplace listing addresses both: it says agent-patched tests get flagged so that a person reviews them, and that release readiness is measured against verified tests and open issues. That listing is TestChimp MCP.